Getting the ext-apps library into an MCP-app widget takes a build step and a widget step. The build step resolves and reads the bundle, converts its `export{…}` ending into `globalThis.ExtApps={…}`, and swaps the result in for a comment placeholder:

```ts
const require = createRequire(import.meta.url);
readFileSync(require.resolve("@modelcontextprotocol/ext-apps/app-with-deps"), "utf8")

const widgetHtml = readFileSync("./widgets/widget.html", "utf8")
  .replace("/*__EXT_APPS_BUNDLE__*/", () => bundle);
```

Here `bundle` is the rewritten text. On the widget side, `const { App } = globalThis.ExtApps` follows the placeholder, and `new App({ name: "…", version: "…" }, {})` runs in an async immediately invoked function. This inlining pattern belongs to the `build-mcp-app` skill of Anthropic's mcp-server-dev plugin.